The hiring-screener skill, part of Anthropic's Small Business plugin in the GitHub repository anthropics/knowledge-work-plugins, screens job candidates against a rubric. Its reference file, `rubric.md`, defines the rubric as "the list of things the job actually requires." That list is the single standard for the rest of the process: every later step is measured against it and against nothing else.